**Putting a purchase-history file where a Claude Managed Agent can read it**

Suppose an application wants its shopping agent to see a customer's recent orders. It can place a Markdown file such as `/purchase-history.md` in that customer's memory store, a beta feature of Claude Managed Agents that keeps files between sessions. In the Anthropic Python SDK (memory methods need a recent release, such as `anthropic>=0.91.0`), the call for this job is `memories.create` under `client.beta.memory_stores`:

```python
seeded = client.beta.memory_stores.memories.create(
    store.id,
    path="/purchase-history.md",
    content=(
        "## Recent purchases\n"
        "- Canvas tote, olive, $89 (Jan 2026)\n"
        "- Wool beanie, rust, $34 (Dec 2025)\n"
    ),
)
```

Printing `seeded.path` shows `/purchase-history.md`. Any cleanup code that deletes `store` has to come after this write.